An instructor at a coding bootcamp is updating a lesson on working with AI coding assistants. Her old slides teach students to copy text into the prompt box, and she wants evidence on whether working developers still give the model information that way.

Anthropic's aggregate data on Claude Code usage from March to September 2026 points to a shift. Over those months, developers became about twice as likely to have a tool server connected or to use a skill, and a third less likely to paste text into a prompt. Anthropic reported these numbers in its article about Claude Opus 5.5 and longer, context-heavy coding sessions, as part of a picture of developers pointing a better-informed Claude at bigger tasks. For her lesson, the figures describe aggregate Claude Code behavior in that period: pasting became less common while tool servers and skills became more common.